`plugin_listed_web_requests_enabled` is a settings update type in the Claude Compliance API's `GET /v1/compliance/activities` feed. It records a change to the organization's "Allow plugin-listed web requests" setting, which lets plugins make the web requests they list. A second plugin-related type, `member_chat_api_keys_enabled`, records a change to the setting that lets members save their own API keys for the sites that plugins use in their chats. Both appear in the `updates` array of a `ClaudeOrganizationSettingsUpdated` activity.